**Exception to `CLAUDE_CODE_ATTRIBUTION_HEADER=0`**

`CLAUDE_CODE_ATTRIBUTION_HEADER=0` tells Claude Code to omit the attribution block (client name, version and conversation fingerprint) from the system prompt, with one exception. Auto mode classifier requests keep the block when two conditions are both true. First, the requests go to `api.anthropic.com`, meaning `ANTHROPIC_BASE_URL` is unset or names that host and no third-party provider is selected. Second, the active credential is not an Anthropic profile or federation credential.